**Where organization analytics live in the TypeScript SDK**

Organization analytics on summaries, users, chat app projects, connectors, plugins, skills and artifacts are all fetched the same way: a GET request below /v1/organizations/analytics/ that yields a page cursor type such as `AnalyticsSkillActivitiesPageCursor`. The Anthropic TypeScript SDK places these under `client.organization.analytics` as `summaries`, `users`, `apps.chat.projects`, `connectors`, `plugins`, `skills` and `artifacts`. None of the seven has a method besides `list`.

```ts
// GET /v1/organizations/analytics/skills
client.organization.analytics.skills.list({ ...params }) // -> AnalyticsSkillActivitiesPageCursor
```